In its Step 0, Anthropic's `k12-lesson-plan-creation` skill tells Claude to determine the lesson's subject from the prompt and any prior conversation, then read the matching reference file:

- math → `references/math.md`
- ELA → `references/ela.md`
- science → `references/science.md`
- social studies → `references/social_studies.md`

If the subject is genuinely ambiguous, or the prompt spans multiple subjects, Claude is to ask the teacher about it in Step 1, the clarifying step.